`schedule` is an optional parameter of `POST /v1/deployments`, the beta Claude API endpoint that creates a Managed Agents deployment (a configured instance of an agent). It has `type: "cron"`, and its presence makes the deployment fire automatically on a recurring schedule. Once `schedule` is set, both `expression` and `timezone` are required. The `timezone` value is validated against the IANA timezone database, so it must be an identifier such as "America/Los_Angeles" or "UTC".

```json
"schedule": {
  "type": "cron",
  "expression": "0 9 * * 1-5",
  "timezone": "America/Los_Angeles"
}
```